**Seeing when a status routine posts and when it stays quiet**

Anyone wanting to see how an automated routine chooses between posting a status update to an on-call channel and skipping it can follow a week of such decisions in Anthropic's oncall-kit repository on GitHub (anthropics/oncall-kit). The web shop, its checkout system and its incident are invented for illustration. Those decisions appear as excerpted cycle-log lines from a checkout "weather" routine, kept in the example file `examples/run1-webshop/weather-week.md`.